**My team hasn't decided yet where we'll run Claude. Does the platform we pick change how much storage we have to bring for Enterprise Frontier Safeguards?**

It does, for two kinds of data. Enterprise Frontier Safeguards (EFS, in beta) requires a bucket in your own cloud account for Sealed Safety Data on every platform. Sealed Safety Data is the prompts, responses, and model reasoning, encrypted in Anthropic's format.

The difference is in Transcripts (readable copies of prompts and responses) and Safety Cases (the cases your team reviews):

- **Claude Platform on AWS:** your bucket is required for them too.
- **Claude Models on Google Cloud (Anthropic managed):** your bucket is required for them too.
- **Claude Platform:** a bucket for them is optional.

Only Claude Platform lets you supply storage for Sealed Safety Data alone.